**I only have two minutes to review a finished `/claude-api hillclimb` run. How is the written summary laid out?**

Open `narrative.md`. `/claude-api hillclimb` iteratively improves a Claude-powered app against a fixed eval, and when the loop ends this file is rewritten one last time in a fixed order. The final status table stays on top, where it was during the loop. Below it comes an executive summary in four parts:

1. **Recommended change**
2. **Versus baseline**
3. **Why trust this**
4. **What else was tried**

For individual cases, go to `report.html`, which is regenerated after this final rewrite.